**Brand-new MCP tunnel in Claude Enterprise, first setup run ever, and there's a CA under Certificates. Does the "switch to a CA that setup added" repair apply to me?**

No, because a first install fails one of its two conditions. That repair is for an install that already worked, where an Owner (Owner or Primary Owner) then looks under **Certificates** on the tunnel's page in claude.ai and finds that setup added a new certificate authority (CA). Both have to be true. When they are, the combination tells you that the install's stored CA was lost, and you move the install onto the new one.

For a research preview tunnel in claude.ai, the repair applies only on release 3.0.0 or later.